The `page` query parameter of the Claude API's List RBAC Groups endpoint (`GET /v1/organizations/rbac_groups`, beta, Claude Enterprise organizations only) is an optional string that selects the following page of results. Its value is the `next_page` token taken from the previous response. If that response contained `"next_page": "eyJjdXJzb3IiOiAicmJhY19ncm91cF8wMSJ9"`, the follow-up request is:

```bash
curl "https://api.anthropic.com/v1/organizations/rbac_groups?page=eyJjdXJzb3IiOiAicmJhY19ncm91cF8wMSJ9" \
    -H 'anthropic-version: 2026-10-21' \
    -H "Authorization: Bearer $ANTHROPIC_API_KEY"
```